Ten minutes before a renewal call, a customer success lead needs to know where an account stands: which contacts are attached, which deals are open, and what past notes say. Gathering that usually means opening several screens.

item, a CRM (customer relationship management) listing in the Claude marketplace, is described as built for this moment. Its listing says it connects live context from seven kinds of data: contacts, companies, deals, lists, saved views, notes, and relationship history. With that context, the listing says, the assistant can answer account questions, find the right records, and help move work forward without jumping between tabs. The lead would put the account question to Claude and let item supply the live records that answer it.